If an outside guest joins a video call midway at an organization on an Enterprise plan, Claude leaves, and it doesn't enter calls with external guests at all, unless an admin has allowed it. A Team plan starts from the opposite default: such calls are permitted until an admin switches them off. These guest rules apply to Claude Meetings, announced in beta by Anthropic on November 12, 2026.